**We have some repos on GitHub and some on GitLab. Can Claude Code run in CI for both, or only GitHub?**

Both are covered. The Claude Code GitHub Actions integration runs Claude in your CI pipeline, and the GitLab CI/CD integration does the same job for GitLab. On GitHub, common uses include automated pull request reviews, issue triage, and scheduled maintenance. The GitLab integration is the choice for CI-driven automation on GitLab. Pick the one that matches where each repository is hosted. If your only goal is automatic review on every pull request, look also at Code Review, a separate Claude Code integration dedicated to that task.